**Worked example: a dashboard with no design in mind**

Suppose a developer using Claude Fable 5 has data, wants a dashboard and cannot say how it should look. The steps below apply advice from the author of "A field guide to Claude Fable 5: Finding your unknowns" (claude.com, July 6, 2026).

**Step 1: explore first.** The author begins almost every coding session with exploration or brainstorming, to set a scope that is neither too narrow nor too wide. The author reports that Claude often finds high-value approaches they would have missed, though it sometimes misses the forest for the trees.

**Step 2: request several designs.** Visual design is hard for the author to articulate but recognizable on sight, so the author asks for multiple approaches to an artifact:

"I want a dashboard for this data but I have no visual taste and don't know what's possible. Make me an HTML page with 4 wildly different design directions so I can react to them."

**Step 3: mock before wiring.** A single HTML file with fake data lets the developer judge a layout without a backend route or changes to the real app. This draws out unknown knowns, criteria one can define only on seeing them. The author prefers to find them early because doing so during implementation can be relatively expensive: small spec or feature changes can mean drastically different code, and undoing previous changes can be harder for the agent.

**Step 4: add a reference.** If the developer likes an existing design component but lacks the words for it, the author's advice is to point Fable at its folder and say what to look for, even if it is in another language. Pictures, diagrams and documentation are options, but the author calls source code the best reference, richer in markup and structure than a screenshot.